**Q: What is a Claude for Manufacturing skill allowed to say about scheduling, and what is off limits?**

A: Under the plugin's scheduling rules, a skill may say that it is safe to run unattended. It may also describe the run as overnight, because that is the intended cadence and it shapes correct behavior: the production-day boundary, the freshness banner and the fallback date range.

A skill may not claim that it schedules itself, and it may not report a scheduled run as having happened. "Chain 3 runs this overnight" is acceptable because it describes the design of the morning-report chain. "I have scheduled the morning report" would be false, and the plugin's scheduling document says no skill says it.